# Code review: a script that cancels dreams on Claude Platform on AWS

The change adds a bash helper that stops a dream, the Dreams API's asynchronous job for reorganizing a memory store.

```bash
cancel_dream() {
  curl https://aws-external-anthropic.$AWS_REGION.api.aws/v1/dreams/$DREAM_ID/cancel \
    -X POST \
    -H 'anthropic-version: 2026-10-21' \
    -H 'anthropic-beta: dreaming-2026-04-21' \
    --aws-sigv4 "aws:amz:$AWS_REGION:aws-external-anthropic" \
    --user "$AWS_ACCESS_KEY_ID:$AWS_SECRET_ACCESS_KEY" \
    -H "x-amz-security-token: $AWS_SESSION_TOKEN" \
    -H "anthropic-workspace-id: $ANTHROPIC_AWS_WORKSPACE_ID"
}
```

**The request is right.** The region appears in both the host name and the `--aws-sigv4` string, the access key and secret go through `--user`, and the session token and workspace ID travel as headers beside the version and beta headers.

**Change requested: the pull request says the helper is safe to run on any dream.** That claim is too broad. Cancellation applies to `pending` and `running` dreams. An already `canceled` dream is simply returned unchanged, so calling the helper again after a successful cancel does no harm. For a `completed` or `failed` dream, however, the API answers with a 400 error. The cleanup job that loops over old dream IDs will meet that error, so it needs to skip finished dreams or handle the 400.

**Change requested: add a stability comment.** The Dreams API is in research preview. Stable endpoints get a deprecation period before changes, but the request and response shapes here are volatile and may change without one. Say so above the function, so that whoever maintains it checks for a shape change when it breaks.